**Worked Example: Matching Requests to Calendly Tool Names in Claude**

The Calendly listing in the Claude marketplace names its tools in a regular pattern: a prefix for the Calendly object, a hyphen, and an action. This exercise takes a series of imagined requests from one user and finds the listed name that matches each in wording.

1. "Which times are open for my intro call Event Type?" The match is `event_types-list_event_type_available_times`. For the schedule rather than the times, the listing has `event_types-list_event_type_availability_schedule`, and for a change to it, `event_types-update_event_type_availability_schedule`.
2. "What meeting locations do I have?" The only tool under the `locations` prefix is `locations-list_user_meeting_locations`.
3. "Make a scheduling link for one use." The name `scheduling_links-create_single_use_scheduling_link` fits. A second sharing tool, `shares-create_share`, appears under a different prefix.
4. "Add an invitee." The corresponding name is `meetings-create_invitee`.
5. "Show my events, then the invitees for one of them." Here the names are `meetings-list_events` and `meetings-list_event_invitees`. The single-item counterparts are `meetings-get_event` and `meetings-get_event_invitee`.
6. "Cancel that event." The match is `meetings-cancel_event`.
7. "List my routing forms and get the first one." Routing forms have two tools in the listing, `routing_forms-list_routing_forms` and `routing_forms-get_routing_form`.

One pattern recurs in steps 5 and 7: a "list" name with a plural object is paired with a "get" name with a singular object. Events, event invitees and routing forms all follow it.